Zero is the smallest log position you can ask about when requesting proof that an Access Transparency event is in the beta transparency log. A negative number, a value that is not an integer, or a request with no position at all is rejected with HTTP `400`. The position travels in the mandatory `leaf_index` parameter of the Compliance API's `GET /v1/compliance/transparency_log/inclusion`. Only one other parameter exists on that endpoint, the string `organization_id`, and a request may leave it out.